An operations lead at a logistics firm tracks which team owns each agent setup in a spreadsheet, and he has started cramming owner, cost center and purpose into one long title.

When he creates an environment through the Claude API's beta endpoint `POST /v1/environments`, three separate body fields cover those needs. `name` is the human-readable label and must be between 1 and 256 characters. `description` is optional free text with a ceiling of 1024 characters. `metadata` is an optional map of his own key-value pairs, where the values are strings.

```json
{
  "name": "route-planner",
  "description": "Environment for the route planning agent.",
  "metadata": {
    "team": "dispatch",
    "cost_center": "4410"
  }
}
```

The cost center is written as the string `"4410"` because `metadata` holds strings. An empty `name` falls below the one-character minimum.